Buyers at an electronics manufacturer paste links to supplier datasheets, and a purchasing assistant built on the Claude API compares the parts. The application saves each fetched document as a text file. Ordinary pages look fine, but every PDF datasheet is stored as a long string starting with `JVBERi0x`.

Nothing is corrupt. When the web fetch tool retrieves a PDF, it returns the file as base64-encoded data (binary content written as text characters) inside a document block:

```json
{
  "type": "web_fetch_result",
  "url": "https://example.com/datasheet.pdf",
  "content": {
    "type": "document",
    "source": {
      "type": "base64",
      "media_type": "application/pdf",
      "data": "JVBERi0xLjQKJcOkw7zDtsOfCjIgMCBvYmo..."
    },
    "citations": { "enabled": true }
  },
  "retrieved_at": "2025-08-25T10:30:02Z"
}
```

The save step should look at `source` first. A `type` of `"text"` with `media_type` `"text/plain"` means `data` is readable text. A `type` of `"base64"` with `media_type` `"application/pdf"` means `data` must be decoded and written out as a PDF file.